Nayid Orozco, Prosper Global's AI Solutions and Delivery Manager, called the disagreements "the most useful part" of a test in which Claude graded 20 real cases from CARM, the organization's community feedback mechanism. Some mismatches came from genuine ambiguity in the grading rubric, and a few led the team to recheck whether the original human grade was right. He said the test supplied a baseline for automated grading and audited the team's own consistency, and that it gave confidence because the divergences were "explainable and instructive, not random."